# Upgrade log: one Kubernetes install and one Docker Compose host

An operator looks after two installs of the Claude Enterprise MCP tunnel stack, both on release 3.0.0 or later, and the company pulls from a private registry. The upgrade steps apply to each install separately, in the same order: verify, rebuild, prepare, apply, test.

**Verify.** No file was edited until cosign had printed `Verified` for the chart and both images. The release was then copied to the private registry, and everything afterward was deployed by the verified digests.

**Rebuild.** Neither install had a forward proxy's CA added to its images, so nothing needed rebuilding.

**Prepare, Kubernetes.** This install is managed with `kubectl apply`, so it followed the Helm instructions wherever `kubectl` had none of its own. Helm commands assume `values.yaml` and the name `mcp-tunnel` unless a step says otherwise. This install is named `tunnel-analytics`, and that name replaced `mcp-tunnel` in every command.

**Prepare, Docker Compose.** Commands ran in the install's deployment directory. In `.env`, `PROXY_IMAGE` and `TUNNEL_CLIENT_IMAGE` both received the new digests. An image just rebuilt on the new release with a proxy CA and pinned would have been left as it was. Only verified or self-built digests belong in these variables, because the daily renewal runs the `PROXY_IMAGE` image too.

**Apply.** On Kubernetes, the operator used the new chart version and digest and recorded both, since later changes need them. The Compose install is a single host that had to keep serving, so it took the no-gap way of applying the change in place of the regular one.

**Test.** Each install's steps ended with a tool call through the tunnel.